**I assumed `extends` would put the parent's fields under their own key, something like `"base": {...}`. Is that how Claude structured outputs treat Java subclasses?**

No. When the Claude Java SDK derives a structured outputs schema from a subclass, the JSON output is flat. Inherited properties appear next to the subclass's own properties in a single object.

```java
static class Base {
    public String a;
}

static class Derived extends Base {
    public String b;
}
```

With a schema derived from `Derived`, the output has this form:

```json
{
  "a": "hello",
  "b": "world"
}
```

No key represents `Base` itself. To get the shared fields under their own key, switch to composition and hold the shared class in a `public` field, which the SDK turns into nested JSON output.